**A Claude apps gateway on a private address needs no declaration**

When a self-hosted Claude apps gateway lives in `10.0.0.0/8`, `172.16.0.0/12`, `192.168.0.0/16`, `127.0.0.0/8`, `169.254.0.0/16`, or `100.64.0.0/10`, Claude Code's `/login` accepts the address with no extra setting. Declaring one of these private ranges anyway, or any block that overlaps them, breaks a validation rule. The rule belongs to the managed setting intended for owned public IPv4 blocks, `gatewayInternalNetworks`, available in Claude Code v2.1.268 or later.